`/write-query`, the skill in Anthropic's Data Analyst plugin that writes SQL from a description, gives Claude several performance rules. One is never to use `SELECT *` in production queries and to specify only the needed columns. Another is to filter early, pushing WHERE clauses as close to the base tables as possible. A third is to use partition filters when they are available, especially date partitions.